**Q: Our leveraged buyout template has far more features than this deal needs. I assume Claude, running the lbo-model skill, will just build a leaner workbook of its own?**

No. The lbo-model skill, part of the model-builder plugin in Anthropic's anthropics/financial-services repository, tells Claude to check first for an attached template file. If one is there, such as `LBO_Model.xlsx`, Claude must copy its structure exactly and populate it with your data. The instruction holds even when the template seems complex or has more features than needed: Claude copies it and adapts it to your requirements. The skill's wording is "Never decide to 'build from scratch' when a template is provided," and it also forbids inventing a new layout.